Panoramas, tall phone shots and squares all arrive at a hiking trail guide app, whose developer wants one Python function that predicts the size Claude will process.

A size fits when each side, rounded up to a multiple of 28, is within `max_edge` and the visual token count is within `max_tokens`. For an image that doesn't fit, a binary search finds the largest fitting width, and portrait images are handled by swapping the sides.

```python
import math

def resized_size(width, height, max_edge, max_tokens):
    def fits(w, h):
        return (math.ceil(w / 28) * 28 <= max_edge and math.ceil(h / 28) * 28 <= max_edge
                and math.ceil(w / 28) * math.ceil(h / 28) <= max_tokens)
    if fits(width, height):
        return width, height
    if height > width:
        h, w = resized_size(height, width, max_edge, max_tokens)
        return w, h
    aspect = width / height
    lo, hi = 1, width  # lo always fits; hi never fits
    while lo + 1 < hi:
        mid = (lo + hi) // 2
        if fits(mid, max(round(mid / aspect), 1)):
            lo = mid
        else:
            hi = mid
    return lo, max(round(lo / aspect), 1)
```

Pass `max_edge=2576` and `max_tokens=4784` for Claude 4.7 and later models, or 1568 for both on all other models. The result is the size before padding.